**Designing fixtures that give an agent real work: the Managed Agents cookbook data**

Claude Managed Agents is Anthropic's hosted runtime for stateful, tool-using agents, and the claude-cookbooks repository on GitHub teaches it through notebooks. Those notebooks read their inputs, called fixtures, from `managed_agents/example_data/`. The fixtures are small, self-contained and checked in, so a reader can run the cookbook end to end without standing up a database, signing up for an API, or wiring any credential beyond `ANTHROPIC_API_KEY`.

Two pressures set the size of each fixture. It has to be small enough that a person can read it in a couple of minutes, open the files and follow what the agent is reasoning about. It also has to be large enough that something genuine remains to be figured out.

Each fixture carries at least one planted trap. The directory's `OVERVIEW.md` gives the goal as handing the agent "something to actually grapple with rather than a toy that always succeeds on the first try." Its examples are a dependency between two bugs, a stale documentation file that disagrees with the code, and a receipt right on the edge of an approval threshold.

The first kind of trap appears in `iterate/`, read by `CMA_iterate_fix_failing_tests.py`. A tiny `calc.py` package has three planted bugs and a matching test file, and one failure sits downstream of another. A careful agent repairs the root cause and watches the second test pass on its own.

The second kind belongs to `CMA_explore_unfamiliar_codebase.py`, where a stale `ARCHITECTURE.md` describes an old monolithic layout that no longer matches the real microservices code. That fixture is not checked in. The helper `utilities.make_unfamiliar_repo_zip()` builds it in memory, because the helper is shorter and easier to read than a directory of stub files and keeps the trap in one obvious place.